**Q: I assumed the research agent in the Claude Cookbook context engineering notebook always has the memory tool. So are the baseline and compaction runs quietly saving notes too?**

They aren't using the memory tool, because they never receive it. The Python agent loop starts from the base tools (`search_files`, `read_file`, `record_finding`) and appends the memory tool spec only when a memory handler is supplied:

```python
MEMORY_TOOL_SPEC = {"type": "memory_20250818", "name": "memory"}

tools = list(BASE_TOOLS)
if memory_handler is not None:
    tools.append(MEMORY_TOOL_SPEC)
```

Baseline, tool-result clearing and compaction runs therefore go without it. The note-taking you may have seen in those runs is `record_finding`, whose findings last for the current session only. Memory, by contrast, means writing to persistent external storage so that information survives across sessions.